# Checklist: before the first `terraform apply` on a Claude Tag channel or workspace

Work through this list when the Anthropic Terraform provider is about to take over Claude Tag settings. The Claude Tag API is in beta and limited to Claude Enterprise organizations.

1. **Decide whether the first apply will clear anything.** For `anthropic_beta_claude_tag_slack_workspace`, it always clears whichever of `enabled`, `instructions`, `model`, `environment_id` and `guest_policy` you omit from `settings`. For `anthropic_beta_claude_tag_slack_channel`, it does so when the channel is already set up.

2. **Import before applying.** The plan carries a warning about cleared settings, but the stored values don't appear in it. Importing the channel or workspace first lets you see those values and keep them.

3. **Check `enabled` against what is inherited.** A cleared setting falls back to the inherited value, and Claude is on when no settings level sets `enabled`.

   | Stored value | Result of omitting `enabled` |
   | --- | --- |
   | `false` | Claude turns on, unless the inherited value is `false` |
   | `true` | Claude turns off if the inherited value is `false` |

   Write `enabled = false` wherever Claude must stay off.

4. **Look for a `guest_policy` of `restrict`.** Dropping it from `settings` clears it, which can let Claude answer while a Slack guest is in the channel.

5. **Confirm the Terraform form of `guest_policy`.** Settings that are objects in the Claude Tag API are written differently in Terraform. The Terraform Registry entry for the `anthropics/anthropic` provider lists each resource's arguments and attributes.

6. **Don't count on `ignore_changes` yet.** A `lifecycle` entry such as `ignore_changes = [settings.instructions]` keeps changes that people make to that setting outside Terraform. On the first apply it does nothing, and an omitted `instructions` is still cleared.